**Design note: a PDF summarizer on the Claude API**

*Basis.* The product facts in this note are those given in the evaluation answers of the Claude Cookbook guide "Retrieval augmented generation", dated July 2, 2024.

*Goal.* Our analysts receive long reports as PDFs. A PDF can be uploaded for Claude to process and summarize, which makes the contents easier to digest. The service will return one summary per report.

*Reasoning style.* Chain of thought (CoT) prompting has Claude reason step by step before it answers. Whether to use it depends on whether the task calls for in-depth thinking that a human would also need to work through. CoT lengthens the output, and longer output may impact latency. We will leave it off for plain summaries, where analysts are waiting on the result. We will trial it for requests that ask Claude to reconcile conflicting figures within a report.

*Tools.* A glossary lookup tool has been proposed. The Claude API bills a tool use request on total input and output tokens, the same basis as a regular request. The tool still raises the count. The tools parameter, the tool use content blocks, the tool result content blocks and a special system prompt all contribute extra tokens. The proposal stays open until we have compared token totals with and without the tool.

*Capacity.* Reports arrive in batches at the end of each month. Before the first batch, the owner will look up our API rate limits in the Rate Limits tab of Anthropic's console, referred to as both the Developer Console and the Claude Console, and size the batches to fit.